An auction house drafts three-slide previews of upcoming lots, and specialists often ask for one more slide. The Go backend currently handles that by starting over with a longer prompt.

Agent Skills on the Claude API can continue on the same container. In the Anthropic Go SDK, the first request sets only `Skills` in `anthropic.ContainerParams`, with no `ID`. The follow-up keeps those `Skills` and the same code execution tool, adds the container `ID`, and extends `Messages` with `response.ToParam()` and the new user message.

```go
next := anthropic.MessageNewParams{
    Model:     "claude-opus-5-6",
    MaxTokens: 16000,
    Container: anthropic.MessageCreateParamsContainerUnion{
        OfContainers: &anthropic.ContainerParams{Skills: skills},
    },
    Tools: []anthropic.ToolUnionParam{
        {OfCodeExecutionTool20260521: &anthropic.CodeExecutionTool20260521Param{}},
    },
    Messages: []anthropic.MessageParam{
        anthropic.NewUserMessage(anthropic.NewTextBlock("Create a 3-slide presentation on the clock lots")),
        response.ToParam(),
        anthropic.NewUserMessage(anthropic.NewTextBlock("Add a fourth slide")),
    },
}
if response.Container.ID != "" {
    next.Container.OfContainers.ID = anthropic.String(response.Container.ID)
}
```